Task automation was giving way to strategic impact, single-function pilots to cross-functional deployment, and incremental efficiency to fundamental shifts in how work gets done. These three movements are how Anthropic characterized the state of AI agents after surveying technical leaders with the research firm Material. It called agents a technology in transition, and the description comes from its 2026 State of AI Agents Report.